**Subagents after a cloud session restarts**

Elena, a data engineer, runs a long migration in a cloud session where Claude has handed parts of the work to subagents. The session restarts midway, and she starts listing the delegated tasks so that she can request each one again.

She may not need the list. Claude Code 2.1.341 (December 9, 2026) added to Claude Code on the web automatic resuming of subagents after a cloud session restarts. The permission prompts of those subagents can still be answered after the restart.

Elena returns to the session in Claude Code on the web, sees that the subagents have resumed, and responds to any permission prompt that one of them is waiting on.